**Admin API key got disabled. Which API call re-enables it?**

None does. For a disabled Admin API key, the Console is the only place where it can be turned back on, so go there instead of writing a request.

The call you may have in mind is the Claude API's Enable API Key endpoint, `POST /v1/organizations/api_keys/{api_key_id}/enable`. It turns a disabled API key back on and makes its `status` `active`, but Admin API keys are excluded from it. If you are building automation that re-enables keys, treat Admin API keys as a manual Console step. Keep in mind too that an archived or expired API key can't be turned back on.